**How the Descript plugin for Claude takes instructions**

The Descript plugin for Claude works from a description of the edit that the user wants. Its Claude marketplace listing gives three examples of such requests: clean up a podcast episode, cut an interview down to its best moments, or turn a webinar into short social clips. The listing sums up the approach with the instruction "Describe what you want."